**Q: My Claude Code hook echoes a friendly note and exits 0, but Claude never seems to see it. Did I break something?**

Probably not. Exit code 0 means success, and what happens to standard out depends on its format and on the event. If standard out is JSON, Claude parses it. Plain text is ignored on most events, which likely explains the missing note. The exceptions are SessionStart, UserPromptSubmit and UserPromptExpansion, where plain text is added to context. That behavior is what makes a state-preserving hook work: a SessionStart hook with the `compact` matcher can print a short summary after a long conversation is compacted, and the summary lands back in Claude's context.